**Q: Designing failover for a Claude Fable 5.2 agent. Which models can pick up a turn without losing the reasoning built so far?**

The list is short. Claude Mythos 5.2 keeps it, since a switch between Claude Fable 5.2 and Claude Mythos 5.2 preserves reasoning. Beyond that pair, Claude Opus 5.6 is the single exception. For turns that run on any other model, the Claude API drops the thinking blocks that Claude Fable 5.2 or Claude Mythos 5.2 produced.

That rule reaches failover directly: the affected turns include retries on Claude Fable 5.2's permitted fallback targets. A model being allowed as a fallback target doesn't mean it can read Claude Fable 5.2's thinking, so design the retry path to work without that reasoning.